ProGuard and R8 work with the Anthropic Java SDK even though the SDK uses reflection. The reason is that `anthropic-java-core`, the artifact with the core SDK logic, is published with a configuration file containing keep rules. Both tools should detect and use the published rules automatically. If it becomes necessary, a developer can also copy the keep rules manually.